The gap-surfacer reference skill in Anthropic's regulatory-legal plugin (claude-for-legal repository) holds three definitions that the plugin's `comments` skill relies on. These are the semantics of the `comment-decision` `gap_type`, the per-send Slack confirmation rule, and the schema of comment-tracker.yaml, the file listing tracked notices of proposed rulemaking (NPRMs) and their status. The `comments` skill instructs Claude to load gap-surfacer before doing substantive work.